**I thought an MCP client states its version and capabilities once per connection. Do I really repeat them on `tools/call`?**

Yes, you repeat them. In Model Context Protocol (MCP) version `2026-07-28`, the `_meta` field of a request carries standard per-request fields. Two are mandatory on every MCP request, `tools/call` included: `io.modelcontextprotocol/protocolVersion` and `io.modelcontextprotocol/clientCapabilities`. The third, `io.modelcontextprotocol/clientInfo`, gives the client's identity, and clients should include it unless they are configured not to. With these fields the server can identify the client without relying on connection state. Inside `params`, it looks like this:

```json
{
  "_meta": {
    "io.modelcontextprotocol/protocolVersion": "2026-07-28",
    "io.modelcontextprotocol/clientInfo": {
      "name": "example-client",
      "version": "1.0.0"
    },
    "io.modelcontextprotocol/clientCapabilities": {
      "elicitation": {}
    }
  }
}
```